`amount` in a call to `POST /v1/organizations/spend_limit_increase_requests/{id}/approve` is the new spend limit that the admin has picked for the requesting member. The value has to come from the admin, because a Claude Enterprise spend limit increase request (a member's ask for more usage, created in claude.ai) carries no requested amount. It is a string in minor units of the billing currency, so `"75000"` means $750.00 in a USD organization. This Spend Limits API endpoint serves Claude Enterprise organizations only and requires an Enterprise Admin API key with the `write:spend_limits` scope.